`task_budget` is a Messages API setting nested one level down, under `output_config`. It states how many tokens an agentic loop should spend on thinking, tool calls, tool results and output. The number is advisory: the API does not halt generation when it is reached. The enforced limit is `max_tokens`, which caps each request. Task budgets are in beta on select models and need the `task-budgets-2026-03-13` header. In Python:

```python
import anthropic

client = anthropic.Anthropic()

with client.beta.messages.stream(
    model="claude-opus-5-5",
    max_tokens=128000,
    output_config={"task_budget": {"type": "tokens", "total": 80000}},
    messages=[{"role": "user", "content": "Trace the slow build and suggest fixes."}],
    betas=["task-budgets-2026-03-13"],
) as stream:
    response = stream.get_final_message()
```